**Does Azure's built-in pooler count as PgBouncer for 0.20.0?**

*We never installed PgBouncer; we just use the one built into Azure, in transaction mode. I assume the 0.20.0 pooling caveat for self-hosted Claude Managed Agents skips us?*

It includes you. The rule covers any servers that reach the database through PgBouncer in transaction mode, and Azure's built-in PgBouncer is one of those cases.

In transaction mode, release 0.20.0 needs PgBouncer 1.26 or later, or agents' sessions can end permanently. The old release has the opposite problem: it can stall behind PgBouncer 1.26 or later. The way through is to leave transaction mode before you upgrade, by switching to a direct database connection or to PgBouncer's session mode. Schedule that switch for a quiet time, since requests can fail while it happens.